Two researchers in the same office both plan to run AI-led interviews from Claude. One asks whether she must register somewhere first. The other asks whether the tool might edit his colleague's interviews when he requests a change.

For Qode's Tracy AI Interviewer, a plugin in the Claude marketplace, an account is required: each user needs a Tracy AI Interviewer account. Signing in from Claude for the first time creates one, so the first researcher gets her account at that first sign-in. As for the second question, the listing states that Tracy AI Interviewer reads and changes only the user's own interviews. Signed in to his own account, the second researcher can read and change his interviews, and his colleague's are outside its reach.